**Q: My Agent Skill's Python script lists its dependencies inline with PEP 723 and runs fine today. Without a separate manifest, how do I make it reproducible?**

Three measures work with PEP 723 inline metadata, the `# ///` comment block in which a script declares its dependencies.

First, pin dependency versions with PEP 508 specifiers:

```python
# /// script
# dependencies = [
#   "beautifulsoup4>=4.12,<5",
# ]
# ///
```

Second, use `requires-python` to constrain the Python version. Third, for full reproducibility, create a lockfile with `uv lock --script`.

Each measure covers something different. The specifier `"beautifulsoup4>=4.12,<5"` limits the library to a range of versions, `requires-python` limits the Python version, and the lockfile is the step that provides full reproducibility.